The offboarding script of a moving-company quote writer treats `404` as "customer already gone" and carries on. Later the developer notices that several movers were never disconnected.

On the unlink endpoint of Linked billing (Claude Platform OAuth, beta), `404` has two meanings: the user profile doesn't exist, or the request lacks the beta header. Rule out the header before concluding anything about the profile. A `400` points to the body instead: `oauth_app_id` is required, and it must have the form of a client ID.

A complete request, where `ANTHROPIC_AUTH_TOKEN` holds the operator service account's access token:

```bash
curl https://api.anthropic.com/v1/user_profiles/uprof_01HV9Z/unlink \
  -H "authorization: Bearer $ANTHROPIC_AUTH_TOKEN" \
  -H "anthropic-version: 2026-10-21" \
  -H "anthropic-beta: user-profiles-search-2026-08-30" \
  -H "content-type: application/json" \
  -d '{"oauth_app_id": "clid_01ABcDeFgHiJkLmNoPqRsTuV"}'
```

The response includes `revoked_connection_ids`, which is empty when no connection was active.